The Intermediate File Rule belongs to `earnings-preview-single`, the S&P Global plugin skill for single-company earnings previews. It tells Claude to create a working directory at the start of Phase 1:

```
mkdir -p /tmp/earnings-preview
```

From then on, the raw data from each MCP tool call must be written to files in `/tmp/earnings-preview/` as soon as the call returns, before the next call is made. The skill's stated reason is that this protects the data from context window compression.